**Path prefixes in `sandbox.filesystem` and `credentials.files`**

Paths in Claude Code's `sandbox.filesystem` lists and in `credentials.files` resolve according to their prefix. A leading `/` marks an absolute path from the filesystem root, and `//` also works for that. A leading `~/` is relative to the home directory, so `~/.kube` becomes `$HOME/.kube`. With `./` or no prefix, the base depends on the file: the project root for project settings, `~/.claude` for user settings. In `.claude/settings.json`, `./output` resolves to `<project-root>/output`.